**Q: For documents with several signers, can the PandaDoc plugin for Claude show me which person is holding things up?**

It can, through the `pandadoc-engagement-tracker` skill. The PandaDoc plugin's Claude marketplace listing says this skill tracks signing progress per recipient across documents that are out. It reports who has signed, who has not, the order involved, and which documents have stalled. The skill can also remind or fix signers, but the listing ties those actions to a condition: they happen on request. For example, you might first review the stalled documents and then ask for a reminder to a recipient who has not signed.